"Requirements for promptable and non-promptable offerings" is the Claude Platform page to consult when a gap in a limit can't be closed promptly. A non-promptable offering depends on limits that its product enforces, and gaps in those limits should be fixed. If a prompt fix isn't possible, the builder should treat the offering as promptable, and that page lists what a promptable offering requires.